Every property is required in a structured outputs JSON schema that the Claude Java SDK derives from a Java class. A developer who knows the Jackson library might try to relax that for one field through the `required` element of an annotation. The attempt has no effect: in `@JsonProperty(required = false)`, the SDK disregards `false`, and the annotated property is marked required along with all the others.